`POST https://auth.claude.com/v1/oauth/par` receives the values of a pushed authorization request in Sign in with Claude (beta) as a JSON body. Three values are fixed in this Python example: `response_type`, `scope` and `code_challenge_method`. Here `AUTH` is `"https://auth.claude.com"`, `JWT_BEARER` holds the assertion type, and `client_assertion()` returns your app's short-lived JWT.

```python
response = httpx.post(
    f"{AUTH}/v1/oauth/par",
    json={
        "response_type": "code",
        "client_id": CLIENT_ID,
        "redirect_uri": REDIRECT_URI,
        "scope": "openid email",
        "state": state,
        "nonce": nonce,
        "code_challenge": code_challenge,
        "code_challenge_method": "S256",
        "client_assertion_type": JWT_BEARER,
        "client_assertion": client_assertion(),
    },
)
```

A public client omits the last two fields.